**Question:** Isn't "Withdrawn" just a polite way of saying the MCP maintainers turned the proposal down?

**Answer:** It isn't, because the two outcomes have separate statuses that name different people. For a Specification Enhancement Proposal (SEP), the primary way to propose a major change to the Model Context Protocol (MCP), Withdrawn means the author withdrew it. A SEP that the Core Maintainers turned down gets the status Rejected. When you are working out why a proposal stopped, the label tells you who ended it: the SEP's own author in the case of Withdrawn, and the Core Maintainers in the case of Rejected.